"I created the agent's conversation and nothing happened," writes a developer building a language-tutoring chat. He has restarted his script three times, suspecting a hang, and each new conversation sits just as quietly.

Nothing is broken. In Claude Managed Agents (beta), a session created without `initial_events` starts in the `idle` status. The field is spelled `initialEvents` in the Java and PHP SDKs and `InitialEvents` in C# and Go. A status of `idle` means that the agent is waiting for input, and here the missing input is the student's first message, sent as a `user.message` event.

The same status can appear later for a different reason. The input that an `idle` agent waits for includes tool confirmations as well as user messages. When his tutor goes quiet mid-lesson, he should consider whether it expects the student's next turn or a confirmation for a tool.